**Q: I called `create` on Claude's batch client in Java and expected the model's answers back. What did I get instead, and what should I hold on to?**

The Message Batches API is asynchronous, so `client.messages().batches().create(...)` in the Anthropic Java SDK hands back an object describing the batch: a `com.anthropic.models.messages.batches.MessageBatch`. You pass `create` a built `BatchCreateParams`.

```java
import com.anthropic.models.messages.batches.BatchCreateParams;
import com.anthropic.models.messages.batches.MessageBatch;

MessageBatch batch = client.messages().batches().create(BatchCreateParams.builder()
    .addRequest(BatchCreateParams.Request.builder()
        .customId("request-1")
        .params(BatchCreateParams.Request.Params.builder()
            .model("claude-opus-5-6")
            .maxTokens(16000L)
            .addUserMessage("Summarize climate change impacts")
            .build())
        .build())
    .build());

System.out.println(batch.id() + " " + batch.processingStatus());
```

Keep `batch.id()`. It is the argument for `retrieve(...)` when you check progress and for `resultsStreaming(...)` when you read the answers. `batch.processingStatus()` reports the batch's status.